Before her team starts handing questions about shipping delays to Claude, a logistics operations lead wants to know what happens between typing a question and getting an answer, and whether anything is checked along the way.

The `/analyze` skill in Anthropic's Data Analyst plugin lays out a six-step workflow for Claude:

1. Understand the question: its complexity, data requirements and output format.
2. Gather data, from a connected data warehouse or from the user.
3. Analyze: calculate metrics, find patterns and compare across dimensions.
4. Validate before presenting.
5. Present findings in a form suited to a quick answer, full analysis or formal report.
6. Visualize where helpful, when a chart communicates better than a table.

Validation is its own step and comes before presentation. If a check raises concerns, the skill tells Claude to investigate and note caveats.